# Meeting Minutes: Reviewing a Week of `thinking_mismatch_allowed` Entries

**Subject:** a research assistant on Claude Fable 5.1, Claude Messages API.

**Background.** Preserved thinking binds each `thinking` block to the system prompt, tools and messages before it. For a week, production sent the beta header `anthropic-beta: thinking-binding-controls-2026-08-01` with no `block_binding` field.

**Item 1: what the entries mean.** On requests that got no error, the API recorded the check and listed each failing block as `thinking_mismatch_allowed`. The group noted that this mode does not turn enforcement on and that the model received the same input as before. It had been chosen as the zero-risk way to locate edits in live traffic.

**Item 2: recording findings.** Agreed that every pair-diff verdict (from comparing consecutive requests) and every confirmed code lead gets one record: the API's `pattern` for the cause, the code site, the traffic class, and a deliberate or accidental label.

**Item 3: decisions.**

| Edit | Site | Traffic class | Kind | Action |
|---|---|---|---|---|
| Timestamp nobody uses in `system` | prompt builder | all chats | accidental | remove |
| Plugin lands inline on request 2 | tool assembly | plugin users | accidental | remove |
| Compaction the product relies on | history manager | long sessions | deliberate | replace with append-only form |
| User-invoked reset starting a new conversation | session handler | all chats | deliberate | replace with append-only form |

The `pattern` for each row is to be added in the API's wording. Any deliberate edit that has no append-only form yet will be measured and then decided.

**Item 4: next step.** To see what enforcement costs, replay a test slice with the header plus `prefix_mismatch_behavior: "drop_block"` under `thinking.block_binding`.